**Q: My code lives on a cloud VM, not on my laptop. Can Claude Code work there, ideally on tasks that carry on after I shut the lid?**

SSH sessions fit this. In Claude Desktop, add an SSH connection first. Then start a session from the **Code** tab and pick your remote machine. Claude runs on that machine, which can be any one you can log in to with `ssh`, such as a dev box or a cloud VM. Claude Code SSH sessions are best for code on a remote machine, or for tasks that can keep running after you close your laptop. A Remote Control session running on the laptop itself differs here, because it needs that computer to stay on.